**`default_config` and `configs` look almost the same to me. What goes in each one in the Managed Agents toolset?**

Both are fields of the `agent_toolset_20260401` entry in an agent's `tools` array, sent to `POST /v1/agents` in Claude Managed Agents (beta `managed-agents-2026-04-01`). Their shapes differ. `default_config` is one object, and a setting such as the permission policy is placed there. `configs` is an array with an entry per tool, each identified by its `name`.

```json
{
  "type": "agent_toolset_20260401",
  "default_config": { "permission_policy": { "type": "auto" } },
  "configs": [
    { "name": "web_fetch", "enabled": false },
    { "name": "web_search", "enabled": false }
  ]
}
```

Here `default_config` selects the `auto` policy, which lets a tool call pause for your approval, and the two `configs` entries disable `web_fetch` and `web_search` by name.